**Encrypted Maven passwords are not hidden from the sandbox**

Passwords stored in `%USERPROFILE%\.m2\settings.xml` can be decrypted by a command running inside the Windows sandbox once the user's profile has been granted for reading. The master password files that make this possible, `settings-security.xml` and `settings-security4.xml`, sit in the same `.m2` directory and are left readable on purpose. This is the designed behaviour of the profile read grant in the Anthropic Sandbox Runtime (srt), whose Windows support is in alpha.